**Q: We use several AI tools, and I'd love to see Claude next to the rest and judge them all by one set of rules. Anything for that?**

Kapalins fits that need. It uses the Claude Compliance API to bring Claude Enterprise activity into one timeline with every other AI tool your organization uses. Each event is attributed to a user and evaluated with the same policy engine and detection rules, and the incidents it raises are backed by an evidence chain.

The Compliance API is the interface that lets security and compliance platforms monitor Claude activity. To connect, ask your Primary Owner to enable it (no other role can), create an access key from Organization settings > API, and follow the Kapalins setup guide.